**Q: Okta wants an exact redirect URI for the Claude Desktop on 3P bootstrap sign-in. A colleague on Entra ID never had to pick a port. What do I register?**

The difference lies in the providers. Entra ID accepts any loopback port, so your colleague can leave `redirectPort` in `bootstrapOidc` unset, and the app uses a free port each time. Okta requires an exact port match, so set `redirectPort` to a fixed integer and register `http://127.0.0.1:<port>/callback` at Okta with that port.

`redirectHost` accepts `127.0.0.1` or `localhost`. Use `localhost` only if your provider's registered redirect URI specifies it. In that case, the URI to register is `http://localhost:<port>/callback`. The same approach fits any other provider that needs an exact port match.